**Do I have to copy my Salesforce records into Claude Cowork by hand for account research?**

I assumed Claude can only see what I paste into the chat, so I've been planning to export everything first.

**Answer:** Pasting isn't required. In Claude Cowork you add connectors, which let Claude work directly with your systems. Add one connector for each tool you want Claude to use. For account research, Salesforce and Google Drive are examples, and Apollo is an optional extra. With Salesforce connected, your prompt can name it as a source for the brief alongside public material such as recent news or a 10-K. You stay in control of permissions and access.